# Decision Guide: Which Zoom Token, and What to Check When It Fails

The questions below apply the advice of the Token and Scope Troubleshooting guide in the Zoom plugin, a partner-built Claude plugin in Anthropic's knowledge-work-plugins repository.

**Is the failing operation a REST call or an SDK join?** By the guide's rule of thumb, a REST call generally needs an OAuth access token, either Server-to-Server (S2S) or user-based depending on the endpoint. An SDK join flow needs an SDK JWT/signature (JWT stands for JSON Web Token), and some cases need product-specific tokens as well.

**For an OAuth token, what is the app doing?** Backend automation across an account calls for the S2S grant. Acting on behalf of users calls for User OAuth. Ensuring the correct grant is one of the guide's common fix patterns.

**Were scopes added to a User OAuth app after people authorized it?** Scopes are the permissions granted to a token. If the list grew after users installed or authorized the app, those existing users may need to reauthorize so that the new scopes are granted. The remedy is to add whichever scopes are missing and then have users reauthorize.

**Does the integration succeed on one account and fail on others?** The guide says this usually has one of four causes. The accounts may differ in plan or enabled features. An admin role or privilege may be absent. The token may carry only a user scope where the endpoint requires an `:admin` scope. Finally, the `me` semantics in use may be wrong for the app type.